**Q: Can I just find-and-replace `.text` with `.text()` and `.parse()` with `await ....parse()` across the repo when upgrading the `anthropic` Python SDK to 1.x?**

Don't. The raw-response changes from 0.x to 1.x concern only values that demonstrably originate in a `.with_raw_response.` call. Start from those calls and follow each result through variables, return values and test fixtures, editing as you go.

A global replace invites two mistakes. One is altering `.parse()` or `.text` on unrelated objects; `block.text` on a message's text block, for instance, is still an attribute. The other is double-awaiting an expression that already has its `await`. Sync-client `parse()` calls take no `await` at all. Code built on `.with_streaming_response` is unchanged by the upgrade and should be left as it is.